A university researcher studying gestures wants to run a vision model on video from Zoom calls through a Windows program. He is unsure whether his project belongs among those that justify drawing the video by hand.

It does, according to the Meeting SDK (Windows) skill in the partner-built Zoom plugin, kept in the anthropics/knowledge-work-plugins repository. The skill lists the self-rendered approach, meaning `IZoomSDKRenderer` plus raw data, as best for six kinds of work: custom rendering engines, video processing and effects, multi-window layouts, recording with overlays, streaming applications, and research or computer vision.

The reason is pixel access. In this approach the SDK passes decoded frames to the app as `YUVRawDataI420*`, while the SDK-rendered approach offers no raw frames at all. To start, he calls `createRenderer()` for a participant, binds it with `subscribe(userId)`, and calls `StartRawRecording()`, which must happen before frames flow.